A developer building an internal cost dashboard for a software company stores a secret for Claude and lists every address that the dashboard talks to, among them one belonging to Anthropic. The request is turned down with status `400`.

The Claude Tag API, in beta for Claude Enterprise organizations only, answers with `credential_host_not_allowed` when a credential in a Bundle (the holder of Claude's repositories, plugins and credentials) covers a host that no credential may reach. Anthropic's own hosts are an example. The message begins with the field at fault, either `allowed_hosts` or `auth.token_endpoint`:

```text
{allowed_hosts or auth.token_endpoint}: includes a host that no credential may reach
```

The restriction holds for every credential, so the fix is to drop the host. For the dashboard, that means removing the Anthropic address from `allowed_hosts` and sending the request again.